**Stops and signals for a Claude agent loop**

An agent loop on the Claude API can be limited in two ways. A stop is enforced from outside the model, by the API or by application code, and the model cannot see it. A signal is a count that the model can see and pace itself against, and nothing enforces it. The two work best as a pair, because a stop alone ends the task with no answer and a signal alone does not hold when a call stalls.

For tokens, the stop is `max_tokens`, which the API applies to one response. It is a backstop and should never be treated as a dial for tuning latency, even where advice on reducing latency suggests it as an output limit. When thinking is on, the cap counts thinking and tool calls along with text. A low value can therefore end the request before any of the answer has been written.

The token signal is the task budget: a single allowance that every request in the loop draws on, and that the model watches counting down. It is a good fit for loops that run unattended.

For calls, the stop is a cap on calls per task, enforced by your code. It is a crude way to end a loop that never finishes, so it needs its own signal, the last-call message. On the turn before the cap is reached, tell the model that its next call is its last. The model can then answer instead of being cut off.

Each limit belongs above what healthy tasks need, and each should be checked on an eval before it ships.